**Company plugins on laptops that have no Git**

An administrator publishes plugins for the sales team from the company's Git marketplace. Sales laptops don't have Git, and he has been adding it to each one only so that the plugins install.

Claude Desktop v20.12914.0 (2026-12-31) improved this for third-party (3P) deployments: plugins from an organization's Git marketplaces could install on computers without Git. The exception is a marketplace whose `credentialKind` is `userGit`, so he checks that value before dropping Git from the laptop setup.

Large files need a second check. In that version, files kept in Git LFS arrived only as placeholders on computers without Git. A later release extended the placeholders to every computer. A plugin that needs such a file should have it committed without Git LFS, with any pinned commit updated.